Whose login does Claude use when someone in a channel asks it to look up a Salesforce record? It does not use that person's. With Claude Tag, the connection to Salesforce is made with a credential that belongs to Claude, set up by an admin as a client ID and client secret. The mechanism behind this is the OAuth 2.0 client credentials flow, which the Salesforce connector relies on.